`pricing.overrides` rows in a Claude apps gateway's `gateway.yaml` set contracted rates per model and upstream, and several of them can match one request. The spend meter then picks the most specific row, in this order:

1. The row whose `model` is the exact string sent upstream
2. The row matching the exact ID the client sent
3. The row naming the built-in model